From hours to seconds is how much faster scientific questions get answered with one Benchling tool, according to Anthropic's case study on the company. Scientists ask in plain English and receive database queries and dashboards, an approach that particularly benefits teams whose technical expertise is limited. The tool behind the reported speedup is SQL Assistant, which is powered by Claude.